**Q: I use Xero. I figured the quarterly estimate in tax-season-organizer only works with QuickBooks?**

It works with Xero too. The skill, from Anthropic's Small Business plugin, treats MYOB, NetSuite, QuickBooks, Xero and Zoho Books as peers. From whichever ledger is connected, Claude pulls a Profit & Loss (P&L) report running from January 1 of the current year to the last day of the most recently completed quarter. It captures gross revenue (total income), total expenses (operating expenses, COGS and so on), and net ordinary income, which is revenue minus expenses. With no ledger connected, Claude asks you to upload a P&L as CSV or paste the key numbers.